Effective permissions of a Workload Identity Federation token on Claude Platform are the intersection of two settings. One is the federation rule's `oauth_scope`, a ceiling that the minted token can never exceed. The other is the target service account's `organization_role`, either `developer` or `admin`, which determines the scopes a rule can grant. Pairing `workspace:developer` with an `admin` service account, for example, gives Claude API access in the rule's workspace only.